**Licenses of pdf-lib and pdfjs-dist**

pdf-lib and pdfjs-dist are the last two entries under "License Information" in `skills/pdf/REFERENCE.md`, the advanced reference for the PDF skill in Anthropic's anthropics/skills repository. pdf-lib, which the reference describes as a JavaScript library for creating and modifying PDF documents in any JavaScript environment, is listed under the MIT License. pdfjs-dist is listed under a different license, the Apache License.